Helen handles support tickets for a small company whose product connects to Zoom. Customers send screenshots showing four-digit numbers, and she wants to route each ticket to the right fix without waiting for an engineer.

Three Zoom OAuth error codes are spelled out in the zoom-oauth skill of the partner-built Zoom plugin (anthropics/knowledge-work-plugins). Error 4711 is a scope mismatch, where scopes are the permissions an app is granted, and the skill sends it to `troubleshooting/scope-issues.md`. Error 4709 is a redirect URI mismatch, meaning the return address does not match exactly, and it goes to `troubleshooting/redirect-uri-issues.md`. Error 4735 is an invalid refresh token; the skill directs it to `examples/token-refresh.md` with the reminder that the app must save the new refresh token. For other numbers, `troubleshooting/common-errors.md` covers error codes 4700-4741.